The jurisdiction delta check in the saas-msa-review skill, part of Anthropic's claude-for-legal repository, compares a SaaS contract's governing law with areas where enforceability diverges. Non-solicits and non-competes are one of those areas. The skill lists them as unenforceable in California, citing Bus. & Prof. Code §16600, as restricted in many EU jurisdictions, and as enforceable with limitations elsewhere. It marks the item `[jurisdiction — verify]`, so the point is to be checked rather than taken as settled.